Claude Ship, Anthropic's pull request product announced in beta on November 23, 2026, leaves the question of what merges to an organization's settings and its GitHub branch rules. One consequence needs attention: a change can merge without a person's review if the team's approval policy and rules allow it. The approval policy is the file in the repository that the Claude Approvals agent applies.